**My filter misses reads of one linked organization**

*I match `compliance_api_accessed` activities where `organization_uuid` equals our subsidiary's ID. Several Security posture reads that I made myself through the Compliance API never match. What's off?*

You are filtering on a field that can be empty. When a Security posture request uses a key for the parent organization, its `compliance_api_accessed` activity has `organization_uuid` set to `null`, so an equality test on that field drops the read. Use the activity's `url`, which names the organization that the request read. If a read still seems absent, check that it qualified for recording: the request must pass the key, scope and version checks and include no query parameter.